**Exam-style case: choosing an integration for Claude ticket routing**

*The case.* A furniture retailer has a working script that sends support ticket text to Claude and gets back an intent such as "Order Status" or "Refund Requests." Two engineers disagree about the next step. One wants whichever option is simplest to build. The other wants whichever option scales better on the web. Describe the options, state what each engineer is arguing for, and explain what settles the matter.

*Model answer.* The script can receive tickets in two ways. In a push-based integration, the ticketing system sends a webhook event to the retailer's routing service. In a pull-based integration, the retailer's code fetches the latest tickets according to a schedule.

The first engineer is describing pull-based, which is the easier of the two to implement. Its drawback is sensitivity to pull frequency: a frequency that is too high might produce unnecessary calls to the ticketing system, and one that is too low might be overly slow.

The second engineer is describing push-based, which is the more web-scalable option. Its price is that the retailer must expose a public endpoint.

Preference alone doesn't decide the question. The choice depends on what APIs the retailer's support ticketing system provides, so the engineers should check those first. Whichever design results, the script has to be wrapped in a service.

*Marking notes.* Award credit for naming both approaches, pairing each advantage with its drawback, and identifying the ticketing system's APIs as the deciding factor. Deduct credit from answers that treat the service wrapper as necessary for only one approach.